**Do Security posture attestations expire?**

By default they do. When someone saves an attestation (a recorded statement about a control) on the claude.ai Security posture page, it receives an end date 90 days after the save. The person saving can instead choose to save it without an end date, and then the attestation has none.

The end date is `review_date`, and its arrival ends the attestation. After that, an automatic control goes back to following its check, and a manual control becomes Not attested. Having no end date doesn't make an attestation permanent: someone can still clear or change it, and on an automatic or information-only control a change in the current value also ends it.